An engineering manager drafting a template for outage reviews wants a sample that separates the quick repair from the preventive work a team promised and may have left undone.

The mock incident record INC-2101 in Anthropic's "Ship Your First Managed Agent" workshop (repository anthropics/cwc-workshops) keeps the two apart. Its fictional cart latency incident of 2026-02-11 came from an N+1 query regression: commit 5d0c7aa turned one database query per request into one per item. The fix was to revert that commit, and recovery took four minutes.

A separate line lists a "Follow-up that never shipped": a query-count regression test in CI (continuous integration, the automated checks run on code changes) for the checkout and cart handlers. Such a test checks how many queries a handler issues. The record names storefront as the owner and says the item was still open as of April.